Fatima's desktop tool for Claude asks its users for three things: a number that has to stay within a range, an access token for the build server, and a choice of several projects at once. She knows Claude Desktop can draw the form for her, but she doesn't know how to express those rules.

Her tool is an MCP Bundle (`.mcpb`), a zip archive holding a local MCP server and a `manifest.json`. Claude Desktop automatically generates a settings UI from the manifest's `user_config` section. The user configuration part of the MCPB Manifest Spec, in the `modelcontextprotocol/mcpb` GitHub repository, explains how to write it. It covers the full schema, configuration types, validation constraints, sensitive-data handling, and multi-select patterns. Fatima reads about validation constraints for the number, sensitive-data handling for the token, and multi-select patterns for the projects.